"Wait ten minutes and hope" is the current strategy in a ski resort's PHP script, which sends slope descriptions to Claude in bulk and then pauses for a fixed time before importing. The developer wants to know for certain when the work is finished.

With the Message Batches API, the batch itself reports its state. In the Claude PHP SDK, code calls `$client->messages->batches->retrieve($batch->id)` repeatedly and stops polling when `processingStatus === 'ended'`:

```php
while ($client->messages->batches->retrieve($batch->id)->processingStatus !== 'ended') {
    sleep(30);  // pause length is the script's own choice
}
```

In this loop `$batch` is the object returned by `$client->messages->batches->create(requests: ...)`. Once the loop exits, the import reads entries from `resultsStream($batch->id)`. It still checks `$entry->result->type` on each one, because an individual request can be `'succeeded'`, `'errored'`, `'canceled'` or `'expired'`.